**Which Claude Code theme token colors a given status**

The auto mode indicator in Claude Code uses the same color as warnings and caution messages, so recoloring it means overriding the custom theme token `warning`. Passing checks and success messages come from `success`, while failures and error messages come from `error`. A pull request shown as merged takes its status color from `merged`. Those four names make up the status group, and they belong under `overrides` in a theme file in `~/.claude/themes/`:

```json
{
  "name": "Status tweak",
  "overrides": {
    "warning": "#fb923c",
    "merged": "#a78bfa"
  }
}
```